**60+ MCP tools for browser automation and data collection**

Advanced browser automation and data collection in Claude Code can draw on a suite of 60+ MCP tools that one Claude marketplace plugin makes accessible to the agent. The full suite can be orchestrated for complex data collection workflows. These tools are reached through the Bright Data plugin, which integrates Bright Data's web infrastructure into Claude Code.